**The Content Mapping Reference in Anthropic's Pitch Agent plugin**

Anthropic's GitHub repository anthropics/financial-services contains a Pitch Agent plugin, and that plugin includes a pitch-deck skill. Among the skill's reference files is `slide-templates.md`, titled "Content Mapping Reference." The file explains how to map source data, meaning the figures and text gathered for a deck, onto the sections of a pitch deck template. Its process is template-agnostic: the principles hold regardless of how a particular template is designed.

Two procedures come before any slide is filled in. The first is template analysis, which Claude carries out before populating a template. It has three steps:

1. Identify all content areas.
2. Note the conventions that the template follows.
3. Distinguish instruction areas from output areas.

The second procedure is the content mapping workflow, which turns attention from the template to the data. It has four steps:

1. Inventory the source data.
2. Match that data to template sections.
3. Identify gaps between the data and the template.
4. Resolve those gaps before populating.

After these procedures, the file lists typical data requirements for common slide types, including market definition slides and market sizing slides, also called TAM (total addressable market) slides. The lists describe what such slides usually need, and they carry a caution in the file's own words: "Your specific template may vary—always follow the template's actual structure." Where a template arranges its market sizing slide differently from the typical list, the template's arrangement is the one Claude follows.